**One customer is connected to both our production app and a test app. How do I cut off just the test app in the Console?**

Go to the test app's **Overview** tab in the Claude Console, find the customer under **Linked customers**, and choose **Unlink** from their row menu. That ends their connection to that one app and leaves the production connection alone.

Avoid the User profiles page for this job. Its **Unlink** action, found in a profile's row menu and at the top right of the profile's own page, ends the profile's connections to all of your apps, test apps included, so production billing would stop too. Both controls belong to Linked billing in Claude Platform OAuth, which is in beta.